# Plan review: winding down a project Workspace in the Claude Console

A team finished a project that ran in its own Workspace, a space inside their Claude Console organization that separates API resources by use case. A reviewer commented on each step of the cleanup plan.

**Step 1: "Look at what the project consumed."**
Fine. Usage is shown at platform.claude.com/usage and costs at platform.claude.com/cost.

**Step 2: "Take the two contractors off the project from the Members page."**
Add a check. At platform.claude.com/settings/members, select the project's Workspace in the dropdown before opening "More actions," choosing "Remove member," and confirming with "Remove." If the dropdown is on "All," the contractors are removed from the whole organization instead.

**Step 3: "Delete the API keys, and restore any that turn out to be needed."**
This won't work, because a deleted key cannot be restored. At platform.claude.com/settings/keys, select the Workspace to list only its keys. The ellipsis beside each key offers "Disable API key" as well as "Delete API key," and deletion is permanent. A replacement would have to be made with "Create key."

**Step 4: "Archive the Workspace, and unarchive it if the project returns."**
Archiving is the right action for a Workspace that is no longer needed when its historical data should be retained. It can't be undone, though, so drop the second half. It also archives every API key in the Workspace. To proceed, click the ellipsis next to the Workspace on the Workspaces page and confirm.